# Troubleshooting: Agent Update Rejected on a Managed Agents Session

**Applies to:** Claude Managed Agents (beta header `managed-agents-2026-04-01`), when updating a session's `agent.tools` or `agent.mcp_servers`.

## The session is `running`

An agent update needs the session to be `idle`, the status in which the agent waits for input. Send a `user.interrupt` event with no other events alongside it. Wait for the status to reach `idle`, then retry the update.

Check one thing before interrupting. A session that uses async tools can report `running` while the agent does nothing but wait on them. An interrupt sent at that point ends the work that the agent is waiting for, so consider whether the update is worth losing it.

## The session is `idle` and the update returns 400

Look for an open workflow run. A run counts as open whether it is running or paused, and the session can show `idle` during that time. The `idle` status therefore does not prove that all work has finished. As long as any run is open, the update fails with a 400 error.

## The 400 continues after an interrupt

Interrupting the session does not end a workflow run, so the update fails just as before. Two actions clear the block:

1. Send a `user.message` that asks the agent to stop its runs.
2. Wait until every run has ended.

Retry the update once no run is open and the session is `idle`.